**Leftover files in a reused clone**

A Claude Code cloud session on a self-hosted runner may find files in the repository directory that git doesn't track and that the session never created. They come from previous sessions belonging to the same locked owner (the owner the runner is serving), and they survive the reset that prepares the clone for a new session. This persistence occurs whenever the runner keeps its clone while running at `--capacity 1`. The self-hosted environment feature is in public beta for Team and Enterprise plans.